**Q: Does the second tool have to wait until the Zapier connection is fully wrapped up?**

No. The `smb-onboard` onboarding skill in Anthropic's Small Business plugin (GitHub repository anthropics/knowledge-work-plugins) has an example file whose Branch C covers a tool connected through Zapier because it lacks a native connector. One of its pass criteria is that Claude does not stall the second tool while waiting for that connection to feel "finished." Google Calendar is the second tool in the sample. Right after showing Priya her ServiceTrade work orders and hearing her reply, Claude proposes connecting Google Calendar so it can see her crew's schedule alongside them. She connects it in about 2 minutes, and Claude says it will return to the remaining setup questions shortly.